**I figured `auto` in Claude Managed Agents was a fixed list of safe and unsafe tools. Then the same tool ran once and asked for approval the next time. Bug?**

That is how `auto` is meant to work, because it decides per call, not per tool. With `"permission_policy": {"type": "auto"}`, the server looks at three things for every call: which tool it is, the input of that call, and the session's content up to that point. A different input or a different history can therefore produce a different result.

Each call ends in one of three ways. The server runs it, denies it, or pauses for your approval, which you give with a `user.tool_confirmation` event. A denial is final: your client cannot override it, the agent gets an error tool result, and the session keeps running.